Which actions make Anthropic test a customer-managed encryption key (CMEK)? On Claude Platform and Claude Enterprise, verifying the key does so, attaching the key to a workspace does so, and so does viewing the key on claude.ai, even though viewing changes no setting. All three lead to Anthropic's key check, which explains why expected access-denied errors, four per check, can show up in AWS CloudTrail after any of them.